**Q: I've written a few skills myself. Am I right that data-context-extractor has Claude check the SKILL.md frontmatter before handing over a generated skill?**

Yes. The data-context-extractor skill, part of the data plugin in Anthropic's anthropics/knowledge-work-plugins repository, has a Quality Checklist that Claude is told to verify before delivering a generated skill. Two of its items concern SKILL.md, the generated skill's main file. One is that SKILL.md has complete frontmatter, meaning both name and description. The other is that the reference files are linked from the SKILL.md navigation section. In the checklist's own words, these are "SKILL.md has complete frontmatter (name, description)" and "Reference files are linked from SKILL.md navigation section".